**Am I right that the three ways into the scientific-problem-selection skill all run in roughly the same order?**

That's correct. In this skill from the bio-research plugin in Anthropic's anthropics/knowledge-work-plugins repository, pitching an idea, troubleshooting a problem and asking a strategic question share a four-step pattern. Claude is told first to request a short version of the idea, problem or question in 1-2 sentences; the troubleshooting prompt adds "or whatever is easy". Second, Claude returns a summary of at most one paragraph that rephrases what the user said to show it was understood. Third comes a request for a bit more detail. Last, Claude guides the user through whichever of the framework's numbered skills fit the case.